# Mock interview: the Claude API from Rust, beyond the basics

These questions cover the Anthropic Rust SDK, the async client library for the Claude API. The SDK itself is in beta, and minor releases before version 1.0 can include breaking changes.

**"A ticket asks for a beta API feature. What changes in your code?"**

The entry point and the types both change. I replace `client.messages().create(params)` with `client.beta().messages().create(params)`, and I take my types from `anthropic::types::beta`, so `MessageParam` becomes `BetaMessageParam`.

**"How does the request say which beta you mean?"**

The params builder carries the name, through `add_beta()`:

```rust
let question = BetaMessageParam::user("Draft a release announcement");
let params = MessageCreateParams::builder()
    .model(Model::ClaudeOpus5_6)
    .max_tokens(1024)
    .messages([question])
    .add_beta(AnthropicBeta::ContextManagement2025_06_27)
    .build();
let message = client.beta().messages().create(params).await?;
```

**"Now suppose the SDK has no type or method for the feature at all."**

Then I ask which piece is missing. For a request parameter, I call `extra_field()` on the params. For a response field, I convert the message with `serde_json::to_value(&message)?` and read the JSON. For a whole endpoint, the client has `get()`, `post()` and the other HTTP methods.

**"Our test machines can't reach the real Claude API. How do you test?"**

I enable the `test-util` Cargo feature, an optional part of the crate, and create a `MockHttpClient` from `anthropic::transport::mock`. It plays two roles. First, it hands back responses that I queued: after `api.push_message(Message::mock("Hi!"))`, the call `api.client().messages().create(params).await?` returns a message whose text is "Hi!". Second, it keeps the requests it received, so `api.last_request().json()` shows me the body my code produced and I can assert on a field such as `max_tokens`.